# Troubleshooting: a Python script outlives its timeout while reading Managed Agents events

**What you see.** A Python script reads events from a Claude Managed Agents session (one run of a stored agent) over raw HTTP. It passes `timeout=(5, 30)` to `requests`, or uses `httpx.Timeout(30)`, yet the process is still blocked long after 30 seconds.

**Why it happens.** `requests` `timeout=(c, r)` and `httpx.Timeout(n)` are per-chunk read timeouts. The timer resets whenever a byte arrives, so neither setting caps wall-clock time, and a connection that trickles data can block indefinitely.

**Preferred remedy.** Replace the hand-rolled HTTP with the SDK's `sessions.events.stream()` and `sessions.events.list()`. Streaming, served at `GET /v1/sessions/{id}/events/stream`, is the primary way to get agent output in real time.

**If raw HTTP has to stay.** Track the deadline in the loop and exit explicitly. Here `chunks` is your own iterator over incoming data and `handle` is your own function:

```python
import time

deadline = time.monotonic() + 600
for chunk in chunks:
    if time.monotonic() > deadline:
        raise TimeoutError("deadline exceeded")
    handle(chunk)
```

**After bailing out.** A script that abandons the connection and comes back later must not simply reopen the stream, because the server-sent events stream does not replay what was missed. On each connect or reconnect, open `GET /v1/sessions/{id}/events/stream` first, then fetch the event list with `GET /v1/sessions/{id}/events`, dedupe the two by event ID, and only then carry on processing.